# Where a tool exception goes: a textbook passage

The tool runner is a beta helper in the Claude API SDKs that runs tools when Claude calls them and manages the request/response cycle. An exception inside a tool has two possible audiences, Claude and the developer, and they receive different information.

**What Claude receives.** The runner catches the exception and, by default, turns it into a tool result flagged `is_error: true`, which lets Claude respond appropriately. The result contains the exception's message. In Python it contains the exception type as well. The full stack trace is never part of it.

A C# developer who wants to choose the wording of that result throws `BetaToolError` from the tool body. The runner converts the throw into a `tool_result` with `is_error: true` and the supplied content. This is the way to shape error content in C#, because the C# runner offers no hook for looking at a result before it is sent.

**What the developer receives.** Python is the only SDK that records a failed tool. When a tool raises an unhandled exception, the Python SDK writes the whole exception, stack trace included, through the standard `logging` module. In every other SDK the developer has to catch the exception inside the tool function, log it, and then return or rethrow.

General SDK logging is a separate matter. The `ANTHROPIC_LOG` environment variable enables logs that include request and response detail:

```bash
export ANTHROPIC_LOG=info    # info level
export ANTHROPIC_LOG=debug   # more verbose output
```

The Python, TypeScript, and Java SDKs read this variable. The Go, Ruby, C#, and PHP SDKs ignore it.